`bucket_name` and `region` each carry rules when you register a Google Cloud External Storage, Anthropic's record of your bucket for Enterprise Frontier Safeguards (beta) customer-owned storage.

* `bucket_name` has to be new, since the Terraform file creates the bucket. It takes 3 to 63 lowercase letters, digits and hyphens, begins and ends with a letter or digit, cannot begin with `goog` and cannot contain `google`.
* `region` has to be one supported single region, such as `us-east5`. Dual-regions and multi-regions are not accepted, and **Connect storage** in the Claude Console lists the supported ones.